**A folder list entry that may not reflect a real change**

Some Compliance API entries about Claude Desktop folder lists can appear even though the lists did not actually change. This is possible when the earlier lists were unreadable, or when two saves of the lists took place simultaneously. Both cases leave the "before" state null. A null also occurs, more simply, when the organization had never saved lists for "Allow only the folders on the list". The field in question is `previous_value` on the update type `claude_desktop_allowed_folders_changed`.